A solo developer builds a Claude-powered tool that drafts grant summaries for small arts groups. When he planned his improvement loop, he chose to keep all his eval cases in one pool, reading failures from it and scoring on it. The score rose, and he wants to write up the gain.

The usual headline of a `/claude-api hillclimb` run is the test-score delta, baseline versus winner, measured on a test split kept apart from the cases used for tuning. His run used no train/test split, so a different rule applies: report the whole-set score delta and label it **directional**.

The label matters because tuning on the same cases that are scored can fool the person doing it. His write-up gives the baseline score on the full set, the winning version's score on the full set, and the difference, marked as directional.